Viktor, a QA engineer at an insurance firm, tries Claude Code on his work computer and sees `SELF_SIGNED_CERT_IN_CHAIN`. He found a command that cleared the error once, but it came back the next morning in a fresh terminal.

With Claude Code, this message and other TLS errors (errors about secure connections) mean that the company injects its own certificate. The fix is to point Node at the corporate CA bundle, the company's certificate authority file, through an environment variable:

```bash
export NODE_EXTRA_CA_CERTS=/path/to/company-ca.pem
```

Viktor replaces the placeholder path with the actual location of his company's `.pem` file. The step he missed the first time is persistence: the `export` line for `NODE_EXTRA_CA_CERTS` belongs in his shell profile, so that it remains in effect for later terminal sessions.